**Two laptops, one button, different results**

Kwame supports a university lab whose researchers each added the same local MCP server for sample tracking to Claude Desktop on 3P. Two of them set its archive tool to **Blocked**. In a Code session on the device, the archive button in the server's panel does nothing on one laptop and works on the other.

The app version explains the difference. The panel is an MCP App, an interactive widget that the server returns. Before Claude Desktop 19.28495.1, the app refuses a call from a user-added local server's widget to a tool that the user turned off or set to **Blocked**. From 19.28495.1, in Code sessions on the device or in WSL, that call runs with no approval prompt.

Kwame should compare the versions. To have the call refused on both laptops, the organization can list the tool in `disabledBuiltinTools` as `mcp__<server>__<tool>`.